The default workspace is not a catch-all for API keys. An auditor who expects organization-scoped keys to turn up there in a Claude Admin API query gets only the keys scoped to that workspace, and adding up the results of every other workspace does not fill the gap. A full inventory, meaning all Developer API keys the auditor's credential is able to list, comes from calling `client.organization.api_keys.list` in the Python SDK with no `workspace_id` filter.

```python
client = anthropic.Anthropic()

all_keys = client.organization.api_keys.list(limit=10)  # no workspace_id
for key in all_keys:
    print(key.id, key.name)
```